`let params = params.max_tokens(64000);` is the first statement of the streaming pattern in the Claude API Rust SDK. It sets `max_tokens`, the output limit, on the request params and rebinds the name `params` to the result. The next statement hands those rebound params to `client.messages().create_stream(params)`. A value of 64000 is above 21,333, the point past which `create()` fails before sending with the default timeout, so this request has to be streamed.

```rust
let params = params.max_tokens(64000);
let mut stream = client.messages().create_stream(params).accumulate().await?;
```